**Q: We send spreadsheet rows to Claude as a batch from Java and write the translations back by index. Half of them landed on the wrong rows. Is this a bug?**

It is expected behavior. The Message Batches API returns results in any order, so index 3 of the output has no fixed relationship to row 3 of your input. Put the row's key into `.customId(...)` on `BatchCreateParams.Request.builder()` when you submit, for example `.customId("row-42")`. When reading results with the Java SDK, get the key back from `response.customId()` and match on that:

```java
Map<String, MessageBatchIndividualResponse> byId = new HashMap<>();
try (StreamResponse<MessageBatchIndividualResponse> results =
        client.messages().batches().resultsStreaming(batch.id())) {
    results.stream().forEach(response -> byId.put(response.customId(), response));
}
```

Never use a result's position to decide where it belongs.